**A server error halfway through offboarding**

Kwame automates offboarding for a design agency. When someone leaves, his job permanently turns off that person's Claude API keys. Last night one call came back with a 5xx server error, and his script logged it, marked the task done and moved on.

Marking it done was the mistake. The call is Revoke API Key, `POST /v1/organizations/api_keys/{api_key_id}/revoke`, in the Claude API's beta organization endpoints. When it returns a 5xx error, the API key might still work. The correct response is to send the same revoke request again.

Kwame changes his job so that any HTTP status in the 500 range triggers another attempt for that `api_key_id` instead of being treated as finished. When a key is revoked, its `status` becomes `archived` and requests that use it are refused, which is the outcome his offboarding needs.